**Briefing: What the Salesforce Connector in the Claude Marketplace Provides**

*Subject.* Salesforce is a connector listed in the Claude marketplace on claude.com. Its listing carries the line "Sell, serve, and operate at scale with Salesforce," and offers a link for adding the connector to Claude.

*Tools.* The connector comes with five tools, which the listing gives in this order:

1. `describe`
2. `discover`
3. `dispatch`
4. `dispatch_readonly`
5. `display_widget`

All five names begin with the letter d. Two of them, `dispatch` and `dispatch_readonly`, share a stem, while `describe`, `discover` and `display_widget` make up the rest of the set.

*Access and controls.* The listing calls the underlying server the Salesforce MCP Server. It states that this server gives teams secure access to two things from inside the chat: Customer 360 data and Salesforce capabilities. It also names three things that the server honors while doing so, namely Salesforce security, Salesforce permissions and Salesforce governance.

*Use by builders.* Apart from data access, the listing says that builders can turn to the Salesforce MCP Server to configure Salesforce and to customize it. The purpose it gives for that work is speed, with builders helping their teams move faster. These descriptions of access, controls and builder use are the listing's own claims about the product.